Someone who wants Claude to help keep up a social media presence, with posts written in their voice, scheduled ahead, published weekly and organized into campaigns around a launch, can find a plugin for that work in the Claude marketplace. Its listing describes Bolta routines as the means of posting every week, and says that by default no post goes out before the user approves it with a yes. That plugin is called Bolta for Social Media.